`skipApprovalsEnabled` controls whether users of Claude Desktop on 3P (20.3155.0 or later) can run tasks in the **Skip all approvals** permission mode, where Claude acts without asking the user. How an administrator withdraws the mode matters for tasks that are already open. To end the mode in those tasks, the administrator changes the key's value to `false` and doesn't remove the key from the managed configuration.